**I've used Claude Cowork for a while and approve the confirmation pop-ups on reflex now. I figure things only go wrong if the safeguards break. True?**

It's mostly the reverse. Most mistakes don't happen because the safeguards failed. They happen because someone clicked through a confirmation that wasn't quite the action they intended, which is exactly the risk of approving on reflex.

Two habits address this in Claude Cowork. Stay in the "Ask before acting" permission mode for anything that sends, posts or shares. Then, when a confirmation prompt appears, read it and check that the action it describes is the one you meant before you approve. The dialog appears because the action matters.